**When both the engine and a mod have a noun**

In Claude Code, a noun on the `$` object that hooks receive can be added by a mod (a plugin built around a hooks module) and can also exist in the engine. Each side then declares it in its own file. The engine's declaration goes in `claude-code.d.ts`. The mod declares the noun exactly once, with no second declaration elsewhere in its folder, and that single declaration is its noun contract, the file `types/index.d.ts`.